# Rollout checklist: publishing skills to Claude for Microsoft 365

Work through this list before adding skills for the Claude add-in in Excel, PowerPoint, Word, and Outlook through the Enterprise Admin Console. The settings apply only to members who sign in to your organization from the add-in.

- [ ] **Open the right page.** Skills are controlled on the Office Agents page, alongside Office apps, features, and document access policies. The add-in separately uses the console's model list, OpenTelemetry collector, and some MCP servers, and that collector and those servers need to allow CORS.
- [ ] **Count the skills.** "Skill bundles" holds 200 at most. The add-in's limits on skill downloads still apply to what you list.
- [ ] **Inspect each URL.** The console rejects pre-signed Amazon S3 URLs, since they carry an AWS access key ID. For a file stored on S3, use a URL with no key ID in it; an Amazon CloudFront URL is one option.
- [ ] **Keep URLs and descriptions short.** The whole configuration, including Claude Desktop settings and permission policies, is capped at 256 KiB, so lengthy entries can hit the cap with fewer than 200 skills.
- [ ] **Recognize the size error.** An oversized save fails, no matter which setting you changed, with this message:

```text
The configuration as a whole: Must be at most 256 KiB as JSON.
```

- [ ] **Fix it in the skill list.** Shorten skill URLs or descriptions, or remove skills, and save again.
- [ ] **Allow time.** An add-in that is online usually picks up a console change within about 10 minutes. If a member still doesn't have it, ask them to restart the Office app.